Fast Mode on Claude Opus 5.5 prioritizes speed. According to Anthropic, it offers up to 2.5x faster output token generation. Anthropic names three uses for it: rapid iteration, live debugging, and interactive agents where output speed results in a better user experience. The description appears in Anthropic's October 22, 2026 announcement of Claude Models on Google Cloud (Anthropic managed), whose customers can use the mode.